Priya maintains a monorepo, and her Claude Code sessions run out of room sooner than she expects. She has been guessing at the cause and shortening her prompts, with little effect.

The `/context` command replaces the guessing. It shows a breakdown of what is consuming the context window: system prompt, tools, memory files, and messages.

If tools take a large share, she can switch off MCP servers she is not using, which removes their tool definitions from context:

```text
/mcp disable <name>
```

If memory files are the heavy part, she can trim large `CLAUDE.md` files. Instructions that matter only for part of the repository can move into path-scoped rules, which load only when relevant. These steps also help in recovering from the `Prompt is too long` error, which appears when the conversation plus attached files exceeds the window.